**Glossary: terms met when bringing a Claude Enterprise MCP tunnel into service**

**Custom connector.** The entry in claude.ai through which members use an MCP server behind the tunnel. Each server needs one, so a further install of an existing tunnel creates none for servers that already have a connector.

**Owner.** The role (Owner or Primary Owner) that adds connectors. The engineer hands over the connector URL, the authentication settings to choose and any OAuth client ID. In the standard steps, the Owner opens **Organization settings > Connectors**, clicks **Add** or **Add connector**, selects the custom connector option (type **Web** if asked), fills in the URL, name and authentication settings, and clicks **Add**.

**Tunnel OAuth configuration.** A connector setting that stays off in the standard steps. Those steps may not apply when the OAuth authorization server is inside your network or its source-IP allowlist blocks Anthropic.

**Connect token.** The credential that the tunnel client presents. On Docker Compose, it is stored in `data/connect-token`.

**`relay authenticated`.** A line in the `tunnel-client` log which means that Anthropic accepted the connect token. It should list your route names. It is no evidence about the domain or the certificate.

**Tool call test.** A member connects to the connector and asks Claude to use one of its tools. Only this call proves that the domain and the certificate are correct.

**Renewal job.** A command scheduled daily on Docker Compose, for example with cron, as a user with access to Docker and with an alert on failure. The **Setup token** and **Your own CA** options need it because the server certificate lasts 90 days. Installs that use their own server certificate skip it.